**Message prefilling and JSON outputs**

Message prefilling means supplying the beginning of Claude's response in the request. On the Claude API it is one of the features that JSON outputs don't support, along with citations. Once a request sets `output_config.format` to make the response follow a JSON schema, Claude's response can't be prefilled in that same request.